**Asked by a reviewer of an internal tool:** Our client handles tool calls serially, and an approver may take a while to click. Any downside beyond slowness?

**Answer:** There are two effects in Claude Managed Agents (beta). First, while a person considers one call, every other call waits behind it, including calls from other threads of a workflow run (the background execution of a program that the agent wrote).

Second, the pending call can close during the wait, for example after an interrupt or when the server archives the thread that made it. A one-at-a-time client still runs the tool once the approval comes, even though the call is closed. The server can refuse the late result, so in Python, catch `anthropic.BadRequestError` around the send of `user.custom_tool_result`.